Hana, a data engineer, wants to check whether the users table in her database still matches the written data model. Both live behind MCP servers connected to Claude Code, one named `postgres` and one named `docs`, and she has been pasting each into the chat separately.

She can point at both directly as MCP resources, items that a server exposes for @ mentions. The format is `@server:protocol://resource/path`: the server name, a colon, then the resource's protocol and path. For example, `@github:issue://123` refers to an issue on a `github` server, and `@docs:file://api/authentication` refers to a document on a `docs` server. A single prompt can hold several references, which suits Hana's comparison:

```text
Compare @postgres:schema://users with @docs:file://database/user-model
```

Typing `@` shows the available resources in autocomplete. With `claude -p`, such a mention stays plain text.